**Can the claude.ai spend export give me project IDs for the whole past quarter? I assumed I could pick any date range.**

No, the period you choose can reach back only as far as the last 30 days. **Export CSV**, on the spend by project or tag page under Organization settings in claude.ai, lists the projects that had spend in that period. Both kinds appear: classic projects and projects in the new projects experience. A project whose last spend was two months ago won't be listed.

You need a role that can view spend by project. Group by project, and the IDs appear in the **Project ID** column, ready for the beta project tag endpoints (header `ce-project-tags-2026-10-09`).